An author of an Agent Skill has up to 1,024 characters in which to tell Claude what the Skill does and when to use it. Leaving that text blank isn't allowed, and XML tags can't appear anywhere in it. The frontmatter field that carries this text and these three rules is `description`, one of the two required YAML fields in the Skill's `SKILL.md` file, the other being `name`.